`mcpFileMentionsEnabled` is a setting for Claude Desktop on 3P, version 20.12914.0 or later, that is off by default. Set to `true`, it lets users type @ in a chat or a task and pick a file from their own Google Drive or Box. Each service needs an entry in `managedMcpServers`: Box's own server, or Google's Drive server, which may also be behind the organization's gateway. The text typed after @ goes to Google Drive or Box before the message is sent. The Enterprise Admin Console labels the setting **Let members add files with @**, and there it has no effect in a HIPAA-ready organization.